Classroom-ready, standards-aligned lesson plans are the job of one of the four agent skills that come with Claude for Teachers. When the lesson is about math, that skill brings in a subject-specific file of teaching guidance headed "Math — lesson pedagogy". The skill is called `k12-lesson-plan-creation`, the file it loads for math is `references/math.md`, and both are published by Anthropic in the GitHub repository anthropics/k12-teacher-skills.